Beta status shapes both how Resumable Messages is identified and which terms cover it. The feature, which resumes a paused Claude turn, has this beta header:

```
resumption-2026-10-08
```

As a beta feature it is provided under your agreement with Anthropic, of which the Commercial Terms of Service are one example, and under the Beta Services section of the Service Specific Terms.